**Scaling out without exhausting Zoom API quotas**

Adding instances behind L4/L7 load balancers should be safe, and draining a queue should not use up Zoom API quotas downstream. The Zoom plugin's reference on distributed meeting creation and event processing addresses each concern with its own measure. For safe horizontal autoscaling, it says to keep webhook ingress stateless. For quota protection, it says to apply concurrency limits to queue consumers.